**Pointed my deployment at a different agent and the update came back 400. The deployment has async tools on. Related?**

It may well be. Scheduled deployments in Claude Managed Agents (beta) start agent sessions on a cron schedule, and the Deployments API checks the agent's models for async tool support at two moments: when you turn async tools on by setting `async_tools` to `{"type": "enabled"}`, and when you change the agent while they're on. If a model doesn't support async tools, the request gets a 400 error.

Your update matches the second case. Check whether the new agent's models support async tools. If they don't, pick an agent whose models do, or set `async_tools` to `{"type": "disabled"}` before making the switch.